**How a pasted key is stored when a connector doesn't rely on OAuth alone**

Encrypted storage applies to the fixed values that a person supplies when connecting Claude to an outside service. OAuth sign-in is the typical way to authenticate with a remote MCP server, an internet-hosted provider of tools and data, but it isn't the only way. A connector may replace OAuth with a fixed credential or combine the two. In Claude custom connectors, that fixed credential can be an API key, and it's kept encrypted just as other connector credentials are.